# Troubleshooting: a zoom-tool run stops without an answer

This entry covers the Anthropic Python SDK's beta `tool_runner` (`client.beta.messages.tool_runner`) as used in the Claude Cookbook zoom-tool recipe, published November 22, 2025. The runner calls a `zoom` function that crops and magnifies image regions for Claude, and `final = runner.until_done()` holds the last message.

## Symptom: `final.stop_reason` is `"pause_turn"`

The API paused a very long turn on the server. As of the recipe's publication, the runner does not resume such turns, so your code has to. Read the transcript out of the runner, add the paused assistant message, and pass the result to a new runner:

```python
snapshot = {}
runner.set_messages_params(lambda params, _out=snapshot: (_out.update(params), params)[1])
messages = [*snapshot["messages"], {"role": "assistant", "content": final.content}]
```

## Symptom: the final message contains no text

Usually the `max_iterations` budget ran out while Claude was still zooming. Give the model one plain turn with no tools, starting from a fresh snapshot:

```python
snapshot = {}
runner.set_messages_params(lambda params, _out=snapshot: (_out.update(params), params)[1])
transcript = list(snapshot["messages"])
if not (transcript and transcript[-1]["role"] == "user"):
    transcript.append({"role": "assistant", "content": final.content})
transcript.append({
    "role": "user",
    "content": (
        "You have used your zoom budget. Answer the original question now, "
        "based on everything you have seen."
    ),
})
wrap_up = client.beta.messages.create(model=model, max_tokens=8192, messages=transcript)
```

## Symptom: the API rejects the wrap-up transcript

Check whether `final.content` was appended unconditionally. When the iteration budget is exhausted, the runner has already written the last assistant message and its tool results into the transcript. A second copy duplicates the tool calls, and the API refuses the request. The `if` test above prevents this, because it adds the assistant message only when the transcript does not already end in a `user` message.